**A 400 error from sampling values carried over from OpenAI code**

OpenAI SDK code redirected to the Claude API can fail with a 400 error because of sampling values left over from earlier tuning. With Claude Mythos Preview or with Claude 4.7 and later models, Anthropic's OpenAI SDK compatibility layer rejects any `temperature` under 1, so a value like 0.7 fails. It likewise rejects every `top_p` value except `0.99`. Leaving `temperature` and `top_p` out of the call altogether is the fix for these models.